A key type that fits either certificate option of a Claude Enterprise MCP tunnel has to be ECDSA, since **Your own CA** rules out RSA for the certificate authority (CA) while **Your own server certificate** allows both. The curve must be a named one: P-256, P-384, or P-521. When the CA is being created new, the combination to use is ECDSA P-384.